A polite refusal followed by a redirect is one pattern modeled in Anthropic's Python support chatbot for the Claude API. The sample customer wants commercial insurance for a small business. The sample answer has three moves: it says Acme does not offer that product at this time, it names products Acme does provide, including car insurance and electric car insurance, and it asks whether the customer wants more detail.

```text
A: Ah! Unfortunately, we don't offer commercial insurance at this time.
However, we do provide a range of personal insurance products including car insurance and electric car insurance.
Would you like to know more about these offerings?
```

This guardrail demonstration is `<example 1>` of the `EXAMPLES` string.